**Decision guide: what changes when your current Opus model gives way to Claude Opus 5.6**

The work of moving Messages API code to Claude Opus 5.6 (`claude-opus-5-6`) depends on where you start. Find your model below. The changes named for models before Opus 5.5 are some of the changes, not all of them. Effort is the setting that you lower to get less thinking.

**If you run Claude Opus 5.5,** prices stay the same, and your thinking and tool choice settings keep working. Begin with two checks: the data retention requirement of Claude Opus 5.6, and whether your code edits earlier turns of a conversation.

**If you run Claude Opus 5, Opus 4.8 or Opus 4.7,** each token costs less on Claude Opus 5.6. Plan for thinking that is always on, for losing the ability to force a tool call, and for a lower default effort.

**If you run Claude Opus 4.6,** the per-token price also falls, though identical text can take more tokens. Claude Opus 5.6 keeps thinking on and rejects both thinking budgets and sampling parameters (`temperature`, `top_p` and `top_k`).

**If you run Claude Opus 4.5 or Opus 4.1,** the Opus 4.6 points apply, and prefill joins them: Claude Opus 5.6 rejects a request whose `messages` end with a prefilled assistant turn.

**If your Opus model is older than Claude Opus 4.1,** treat Claude Opus 4.1 as the starting model and use its changes and its migration checklist.